**More than its title suggests: audit log types in an IAM reference page**

The API reference page titled "IAM permissions for Claude Models on Google Cloud (Anthropic managed)" lists audit log types, even though its title mentions only permissions. IAM is Identity and Access Management, through which access is granted on Google Cloud. The offering that the page covers, Claude Models on Google Cloud (Anthropic managed), is the one in which Anthropic operates the Claude API for a Google Cloud project. That offering has audit log types, and this page lists them next to its permissions and roles.